Someone teaching Claude a new acronym, term or bit of shorthand might say "X means Y" or "remember this." Where the definition is saved depends on how often it comes up. Every such item goes into `memory/glossary.md`, the complete glossary, and only the frequently used ones get a second entry in the Quick Glossary of CLAUDE.md, Claude's compact working-memory file. These instructions belong to the memory-management skill in Anthropic's productivity plugin, published in the GitHub repository anthropics/knowledge-work-plugins.